People who have no 3D printer can still design a physical object with Claude and make it. Claude helps with building from other materials, and that help includes printable templates. The feature to use is the same one that produces models for printing: Claude 3D Builds, which Pro, Max, and Ultra subscribers can use while it is in beta.